Exam forecasts that fit nobody's real classes, a stock outline format and a stock drill intensity are what a law student gets from a generic configuration. The fix is detail: the more specifically the student answers, and the more outlines, graded essays and old exams they upload, the better the results match their courses. This follows from the design of Anthropic's law-student plugin, in which all commands read the configuration written by the cold-start-interview skill (repository anthropics/claude-for-legal).